**Imports from `@anthropic-ai/claude-agent-sdk` in migrated TypeScript code**

`@anthropic-ai/claude-agent-sdk` is the module path that TypeScript import statements use after a move from the Claude Code SDK to the Claude Agent SDK. Every import from `@anthropic-ai/claude-code` has to be changed, not only the first one found. In the example, the imported names `query`, `tool` and `createSdkMcpServer` are identical on both lines, and only the path differs.

```typescript
// Before
import { query, tool, createSdkMcpServer } from "@anthropic-ai/claude-code";

// After
import { query, tool, createSdkMcpServer } from "@anthropic-ai/claude-agent-sdk";
```